**`match event.type` for tool input in the Anthropic Python SDK**

`match event.type` with guarded cases routes Claude streaming events to the three accumulation steps. A `dict[int, str]` keyed by `event.index` stores each block's string:

```python
import json
import anthropic

client = anthropic.Anthropic()
tool_inputs: dict[int, str] = {}

with client.messages.stream(
    model="claude-opus-5-6",
    max_tokens=1024,
    tools=[{
        "name": "get_weather",
        "description": "Get current weather for a city",
        "eager_input_streaming": True,
        "input_schema": {
            "type": "object",
            "properties": {"city": {"type": "string"}},
            "required": ["city"],
        },
    }],
    messages=[{"role": "user", "content": "Weather in Lisbon?"}],
) as stream:
    for event in stream:
        match event.type:
            case "content_block_start" if event.content_block.type == "tool_use":
                tool_inputs[event.index] = ""
            case "content_block_delta" if event.delta.type == "input_json_delta":
                tool_inputs[event.index] += event.delta.partial_json
            case "content_block_stop" if event.index in tool_inputs:
                raw_input = tool_inputs[event.index]
                try:
                    parsed = json.loads(raw_input)
                except json.JSONDecodeError:
                    print(f"Invalid tool input: {raw_input}")
                else:
                    print(f"Tool input: {parsed}")
```

The stop case catches `json.JSONDecodeError` because `eager_input_streaming` delivers fragments that the server has not validated.